`type` and `organization_id` appear on each Safety Case that Anthropic's beta Safety Cases API (Compliance API) returns, and both are missing from a Safety Case file, the version Anthropic can write to your cloud bucket. Three fields exist only in the file: `schema_version`, `transcripts[].object_key` and `derived_data_object_keys`. The field `transcripts[].user_profile_id` is handled differently too. A file omits the key when there's no user profile ID. The API sets it to `null` when there's none, and also when the message is more than 28 days old.